**Permissiveness ranking of permission modes**

Permissiveness is the order in which Claude Code ranks its permission modes, from least to most permissive:

1. plan
2. Manual and `dontAsk`
3. `acceptEdits` and auto
4. `bypassPermissions`

Within the third step, `acceptEdits` and auto each count as more permissive than the other. The ranking matters when you dispatch from an agent view (research preview) opened with `←`, where a project's `defaultMode` is refused if it is more permissive than the mode of the session you came from.